**Q: I'm browsing Anthropic's claude-for-legal repo on GitHub. What does vendor-ai-review actually do?**

It is a skill in the ai-governance-legal plugin of the anthropics/claude-for-legal repository, and it reviews a vendor's AI terms against your team's governance positions. The terms can come as an agreement, an addendum, or the AI provisions inside a vendor's terms of service. The skill flags four kinds of issue: training on your data, liability, model changes, and consistency with your own AI policy. The positions it compares against come from the team's practice profile, which the plugin learns from your AI policy, a reference impact assessment and your key vendor AI agreements. Like every output of the plugin, the review is a draft for attorney review, not a legal conclusion.